A managing partner at an architecture studio has a new assistant. The office's IT contractor must give the newcomer access to the partner's mailbox and take it away from the previous assistant.

The Zoom Mail API handles this with delegates, under the Settings.Delegates tag. Four operations appear in `references/mail.md`, the Mail reference in the `rest-api` skill of the partner-built Zoom plugin for Claude (repository `anthropics/knowledge-work-plugins`):

```
GET    /emails/mailboxes/{email}/settings/delegates                  list_mailbox_delegates
POST   /emails/mailboxes/{email}/settings/delegates                  grant_mailbox_delegate
GET    /emails/mailboxes/{email}/settings/delegates/{delegateEmail}  get_mailbox_delegate
DELETE /emails/mailboxes/{email}/settings/delegates/{delegateEmail}  revoke_mailbox_delegate
```

The contractor lists the mailbox's delegates with GET, grants new delegate access with POST on the same path, and revokes the former assistant's access with DELETE on the path ending in `{delegateEmail}`. A GET on that longer path returns the specified delegate.